**A modified-block error after returning a tool result**

Midway through running tools for Claude, an application may get this 400 response from the Claude API:

```text
messages.{i}.content.{j}: `thinking` or `redacted_thinking` blocks in the latest assistant message cannot be modified. These blocks must remain as they were in the original response.
```

A block was edited, reordered or dropped from a run of blocks, possibly in any assistant turn despite the word `latest`. Resending the turn untouched fixes it. Which blocks to return is one subject of thinking with tool use, alongside tool choice, changes during a turn and where thinking appears.